**Partial failure in `agentpolicy stop`**

`agentpolicy stop`, the kill switch of the openshell-policy reference (anthropics/claude-quickstarts), carries on when one of its steps fails. The remaining steps run, the failed ones are named in the output, and the exit status is non-zero. Writing the stop to the ledger is one of the steps that can fail. If the disk is full, the command still halts the sandboxes, and it prints a warning in capitals that the dispatcher, the service that starts workers for sessions, will keep serving those sessions until the stop can be written.